Months ago, a Mac administrator at a state court system pushed some Claude Desktop settings to individual user accounts. She has since added a profile for the whole computer, so many Macs now hold settings in both places, and an app update is coming.

For a Claude for Government deployment on macOS, she should copy all keys from the user-level profile into the computer-level profile, also called the machine profile. Timing matters on a Mac that has both: the copy must happen before Claude Desktop updates, because newer versions ignore the user-level profile.

The result is one machine profile in the `com.anthropic.claudefordesktop` domain that holds every key, including `bootstrapUrl`, `disableDeploymentModeChooser`, and `deploymentMode`. Claude Desktop reads managed configuration at launch, so users who have it running should fully quit and reopen it after the change.